Comparing reports, detecting incomplete days and scheduling authorized incremental retrieval are tasks in which the freshness of Google Search Console data matters. A Claude marketplace skill meant for these tasks designs the date windows and the freshness metadata for final, recent and hourly API results. It comes with the plugin GSC (Search Console) Optimizer - Automations.app, which lists it as `gsc-api-freshness-windows`.